**Q: If I only get one part of a supplier quote request right, which should it be?**

A: The Claude for Manufacturing plugin points to the response specification. Its supplier-quote-request skill includes a reference file, `bid-comparability.md`, which describes the response specification as "the highest-leverage line in the whole package" and also the one most often left out. A response specification is the format that the buyer mandates for supplier bids: how prices, tooling, lead times and terms must be laid out when the bid comes back. The stated aim is to make bids "comparable by construction," so that the comparison is settled by how the request was written and does not have to be rebuilt once the replies arrive.